Tomás works alone on a macOS laptop and keeps all his agent instructions in `AGENTS.md`. His Claude Code sessions aren't reading that file directly, he has nothing Claude-specific to add, and he doesn't want to maintain a second document.

In Claude Code, `CLAUDE.md` can be a symbolic link to `AGENTS.md`:

```bash
ln -s AGENTS.md CLAUDE.md
```

When it succeeds, the command prints nothing. Claude follows the link and reads the contents as `CLAUDE.md`. Editing works differently: the Edit and Write tools won't write through a symlink, and their refusal points Claude to the link's target, so changes land in `AGENTS.md`. If Tomás later wants Claude-only instructions, or a collaborator on Windows clones the repository, he should replace the link with a `CLAUDE.md` containing an `@AGENTS.md` import.